**Organization settings for Cowork web fetch**

Organization settings can restrict web fetch, the feature that lets Claude read a web page in a Cowork task on your computer. In some organizations web fetch isn't available, and Claude fetches no links. An admin can also require a prompt before each fetch, in which case the Allow all for this website button might cover only the current link. This describes the latest Claude Desktop; earlier versions and cloud tasks can differ.